**Starting a command from the session overview**

Omar is watching three Claude Code tasks on one screen and wants to run his tests alongside them. Until now he has left the screen, typed the command in his shell and come back.

The screen he is using is agent view, opened with `claude agents`, and its dispatch input at the bottom accepts shell commands as well as prompts. When the first character typed is `!`, the input dispatches a background job instead of a Claude session. The `!` is displayed as a prefix, everything typed after it is the command, and `Enter` starts the job.

For his tests, Omar types `!`, then `pytest -x`, and presses `Enter`. The result is the same kind of job that `claude --bg --exec 'pytest -x'` starts from a shell. Agent view is in research preview, so its interface and keyboard shortcuts may change.